"Improve user experience" is too vague to serve as a success metric in a feature spec, because it names nothing specific that can be measured after launch. The phrase is the counterexample used by write-spec, the skill in Anthropic's product-management plugin that writes specs and product requirements documents, when it says that success metrics should be both specific and measurable.